The company proxy's name appears nowhere in the diagnostic output for a vineyard group's harvest-planning assistant, even though a developer remembers entering the address for setup. The assistant runs over an MCP tunnel in Claude Enterprise, installed with Helm.

When the tunnel client's `doctor` command shows a `relay.anthropic.com` hostname with no `path` line naming the HTTP forward proxy, work through these steps:

1. Set the forward proxy's address for the tunnel client. On Helm, it goes under `tunnel.client.extraEnv`.
2. Remove any `NO_PROXY` entry that matches the hostname.
3. Apply the change to the stack.
4. Run `doctor` again, on Helm only after the rollout ends and no old pod is listed.

Keep the direct route to Anthropic open in the meantime. A tunnel client without the proxy's address connects directly and loses its connection when that route closes.